"I set up a backup model, so why did my player still get turned down?" asks the developer of a tabletop war-game companion that runs on `claude-sonnet-5-5`.

The app uses server-side fallback, the Claude API beta (header `server-side-fallback-2026-07-01`) that retries a refused request on another model. When the final response is still a refusal, two fields explain the cause: `stop_details` and `usage.iterations`. The second one lists each model that ran, in order.

The most likely finding is a `fallback_message` entry in that record. Its presence on a refused response means that a fallback model did run and declined as well, so the retry worked as configured. The fix is to rephrase the request. If no such entry is present, the developer looks at the other causes, such as a rate-limited fallback model or a refusal category that is never retried.